Claude needs a place to run code and a tool that the code may call. A Claude API request supplies the first with the code execution tool (`code_execution_20260120` is the earliest version that works) and the second with a custom tool marked by `allowed_callers`. Passing both, as this Anthropic Python SDK call does, turns on programmatic tool calling.

```python
client = anthropic.Anthropic()

response = client.messages.create(
    model="claude-opus-5-6",
    max_tokens=4096,
    messages=[{"role": "user", "content": "Total the revenue for each region"}],
    tools=[
        {"type": "code_execution_20260120", "name": "code_execution"},
        {
            "name": "query_database",
            "description": "Execute a SQL query against the sales database.",
            "input_schema": {
                "type": "object",
                "properties": {"sql": {"type": "string"}},
                "required": ["sql"],
            },
            "allowed_callers": ["code_execution_20260120"],
        },
    ],
)
```